Code artifacts have their own delete endpoint in the Compliance API for Claude Enterprise organizations, named Delete code artifact. It is needed because deleting a claude.ai chat does not delete them. The exception covers code artifacts of two origins: the ones that Claude created in the chat, and the ones that a user created by sharing content from the chat. As with other Compliance API deletes, a successful call is permanent.